**I'm a bit nervous about this. If I ask Claude to schedule something through Buffer, it waits for my approval before it goes live, right?**

Not by default. With the Buffer plugin from the Claude Marketplace, scheduled posts publish automatically. To review first, ask Claude to save the posts as drafts; then nothing publishes until you approve it in Buffer.

For timing, the plugin gives Claude three options: add a post to your Buffer queue, set a specific publishing time, or publish right away. A request like "schedule these three posts to my queue" will therefore lead to publication with no further step from you, while "save these three posts as drafts" holds them for your approval.